**Code Review for Claude Code**

Code Review is a named feature of Claude Code, Anthropic's product for using Claude in the terminal to write, review, and ship code. It is something a user sets up, and the Claude Help Center has an article for that step, titled "Set up Code Review for Claude Code." Automated security reviews in Claude Code are covered in a separate article from Code Review.